# Briefing: Claude Enterprise for a Security Review

**Subject:** Security and compliance controls that Anthropic lists for Claude Enterprise, its plan for workforce access to Claude. Anthropic describes the plan as built for organizations with real compliance obligations.

**Sign-in and provisioning.** Identity features cover single sign-on (SSO), domain capture, and role-based access control. Accounts can be provisioned through directory sync (SCIM) and through JIT (just-in-time) provisioning.

**Logging.** Four visibility features are offered: audit logs, OpenTelemetry, a Compliance API, and an Analytics API. According to Anthropic, the data flows into the DLP (data loss prevention), SIEM (security information and event management), and monitoring tools that a security team already has running.

**Data.** An organization can set custom data retention, use customer-managed encryption keys, and choose US-only inference. Anthropic marks data retention controls and audit logs as currently available on Claude Enterprise only.

**Network.** IP allowlisting is available, along with network-level access control. The second of these stops personal or non-corporate Claude instances from being accessed from enterprise networks.

**Health data.** Processing Protected Health Information (PHI) through Claude Enterprise in accordance with HIPAA depends on the HIPAA-ready configuration. That configuration comes with a BAA (Business Associate Agreement) from Anthropic, and the organization can process PHI this way once it is enabled.